**MCP server restrictions among Claude Code's admin controls**

MCP server restrictions in Claude Code let an administrator limit which MCP servers run in an organization, anywhere from deploying a fixed approved set to disabling MCP entirely. They are configured with the `managed-mcp.json` file and with settings such as `allowedMcpServers` and `deniedMcpServers`. These restrictions are only one of the administrative controls that an organization can enforce in Claude Code. Permission rules and sandboxing belong to the same group, along with other admin controls, so an administrator deciding what to enforce considers MCP restrictions next to them.